Zoom's classic OAuth scopes `meeting:write` and `meeting:write:admin` cover the management of registrants, polls and surveys. For registrants they list Add a meeting registrant, Delete a meeting registrant, Update registrant's status, Perform batch registration and Update registration questions. For polls they list Create a meeting poll, Update a meeting poll, Delete a meeting poll and Perform batch poll creation. For surveys they list Update a meeting survey and Delete a meeting survey. The classic scopes reference of the Zoom plugin for Claude gives these under both scopes.